# Case study: rolling out a cost code tag for Claude projects

An organization wants its Claude projects labeled by cost code. It uses a tag key, a named label for projects that either accepts any value or accepts only values from its list. The Compliance API feed, `GET /v1/compliance/activities`, records the rollout under three tag key types.

The key's creation came first and appeared as `claude_project_tag_key_created`. Next, the valid codes were added to the key's list, which the feed logged as `claude_project_tag_key_values_updated`. That type appeared again when an old code was archived from the list, and once more when the code was put back.

Changes to the key's own behavior used `claude_project_tag_key_updated`. The organization restricted the key to listed values only, then had it ask for a value on new projects. A change to whether the key is allowed or required on chats and sessions would carry this type too, as would a switch back to accepting any value. Archiving the whole key, or making it active again, also falls here, whereas archiving a single value belongs to `claude_project_tag_key_values_updated`.

To see the rollout next to project activity, the team added lifecycle types to the filter:

```http
GET /v1/compliance/activities?activity_types[]=claude_project_tag_key_updated&activity_types[]=claude_project_tag_key_values_updated&activity_types[]=claude_project_created
```

The other lifecycle types available are `claude_project_archived`, `claude_project_deleted`, `claude_project_reported` and `claude_project_sharing_updated`, which covers updates to a project's sharing settings.